A warehouse chatbot must look up stock before answering, so its developer makes the model call the `check_inventory` tool on every first turn. Pointed at Claude Fable 5.2, those Messages API requests fail with a 400 error.

The cause is the tool choice setting, which tells the model whether it may or must call a tool. On Claude Fable 5.2 and Claude Mythos 5.2, the values split this way:

```text
{type: "auto"}                supported, the default
{type: "none"}                supported
{type: "any"}                 400 error
{type: "tool", name: "..."}   400 error
```

Both ways of forcing a call are rejected: `any`, and `tool` with a specific name such as `check_inventory`. Claude Fable 5.1 has the same restriction. To clear the error, the developer removes the forced setting and uses `{type: "auto"}`, or `{type: "none"}` on turns that shouldn't call tools.